**Q: I spend most of my day in browser tabs, and I figured the only way to get Claude's help was to keep a separate chat open and switch back and forth. Does Anthropic make anything that puts Claude right there in my browser next to what I'm looking at?**

A: Yes, Anthropic has a product for this called Claude in Chrome. It brings Claude into your browser so that Claude works alongside any page, which means a separate chat is not your only option. The Claude Help Center has a collection of five articles on Claude in Chrome. They cover getting started, permissions, using it safely, admin controls and troubleshooting.